A department training coordinator wants to recommend an AI course to new lab members, but she needs to know what ground it covers before she sends it around.

The beta Claude Academy course AI Fluency for Scientists is organized into six sections, in this order:

1. Lay the groundwork
2. Give AI the context and goals it needs
3. Build good habits for working with AI
4. Learn to work agentically
5. Find the edge of Claude's evolving capabilities
6. Set benchmarks for the progress that matters to you

The sequence moves from planning how to collaborate and what to share, through context and working habits, to handing over whole workflows, testing how far AI can go, and measuring new models against one's own tasks.